A search that hands back a function the team renamed two weeks ago, or references a module removed in the last sprint, and gives no warning that either is stale, is a failure Anthropic described in May 2026 in "How Claude Code works in large codebases." The cause, Anthropic says, is an embedding pipeline that falls behind busy engineering teams, leaving the index out of step with the code. This can happen at large scale to tools that embed the whole codebase and fetch relevant chunks at query time, known as RAG-powered AI coding tools.